With `computer_toolset_20260801`, the toolset version of the computer use tool on the Claude API, each action that Claude requests is a `tool_use` block. The block's `name` holds the member tool (the individual action, such as `left_click`), and the block also includes `"toolset_name": "computer"`. Several blocks often appear in one turn, which is known as a batch action.

```json
{
  "type": "tool_use",
  "id": "toolu_01WkoTUvSHDzTBu2xnGk8Ep8",
  "name": "left_click",
  "toolset_name": "computer",
  "input": { "coordinate": [512, 742] }
}
```